Lena maintains an email agent for a wedding planner and wants each new vendor request added to a stored to-do board. She looks for an append call, and considers saving an object that contains only the new item.

That would not fit the UI State and Components Specification from the email-agent demo in anthropics/claude-agent-sdk-demos. Its TypeScript write operation, `uiState.set<T>(stateId: string, data: T): Promise<void>`, sets or updates the entire state stored under an ID. Actions and listeners, the code that updates state, work on the full object: they read it with `get`, change it, and write all of it back with `set`.

```typescript
interface Board {
  tasks: string[];
}

const board = (await uiState.get<Board>("task_board")) ?? { tasks: [] };
board.tasks.push("Confirm florist");
await uiState.set<Board>("task_board", board);
```

The fallback covers the null that `get` returns for a state that doesn't exist.